# Before and after: four thresholds in Claude Code 2.1.352

Four changes in the December 17, 2026 release turn on a number. Each holds only under its own conditions.

**32 MiB: published artifacts.** The Artifact tool publishes pages and files. Its ceiling rose from 23 MiB to 32 MiB, so a 28 MiB file that was over the earlier limit fits under the new one.

**500K: the auto-compact window.** This figure went down. In Claude Desktop's Claude tab on third-party providers, Sonnet 5.5 and Haiku 5.5 moved from a 1M window to 500K. Admins can choose a different value with `autoCompactWindow`.

**30 minutes: MCP event subscriptions.** This cutoff was lifted in Remote Control, VS Code and Claude Desktop sessions, where subscriptions to events from MCP servers had ended after half an hour. The subscription feature had been introduced in 2.1.349 (December 16, 2026) as an opt-in beta on Pro, Max and Ultra.

**One minute: backgrounded commands.** A command older than a minute began moving to the background when a subagent has a message. This applied on Bedrock, Vertex and Foundry, or with telemetry off, and not in `claude -p` or on self-hosted runners. Hook authors should note the side effect: a `PostToolUse` hook receives an empty success, without output, for a command moved like this. The following variable prevents that, but it switches off all background tasks:

```
CLAUDE_CODE_DISABLE_BACKGROUND_TASKS=1
```